Every call from a ski resort's new export script comes back "not found", although the developer has checked the URL paths three times. The deployment's secret was never set, so the requests leave with no credential at all.

On the Compliance API, a request that carries no key, or a key of another type, returns a 404 (Request not authenticated) rather than a 401. This holds on every endpoint except organization settings and Security posture. The 401 Unauthorized status covers a Compliance Access Key (`sk-ant-api01-...`) or Admin API key (`sk-ant-admin01-...`) that was sent but does not authenticate.

Before treating a 404 as a missing resource, the developer should confirm that the `x-api-key` header is populated and that its value is one of those two key types. A script that drops items from its queue on every 404 would otherwise discard them wrongly.